Aiko uses a shared office Mac where she would rather not install extra software. She still wants to publish her MCP server under her studio's domain by placing a verification file on its website.

HTTP authentication for the official MCP Registry (currently in preview) accepts an ECDSA P-384 key, and that path works on LibreSSL, the default `openssl` binary on macOS. In her server project directory she generates the key pair on the `secp384r1` curve and writes the compressed public key into the `mcp-registry-auth` file:

```bash
openssl genpkey -algorithm EC -pkeyopt ec_paramgen_curve:secp384r1 -out key.pem

PUBLIC_KEY="$(openssl ec -in key.pem -text -noout -conv_form compressed | grep -A4 "pub:" | tail -n +2 | tr -d ' :\n' | xxd -r -p | base64)"
echo "v=MCPv1; k=ecdsap384; p=${PUBLIC_KEY}" > mcp-registry-auth
```

The `k=ecdsap384` part names the key type. Next she hosts the file at `/.well-known/mcp-registry-auth` on the domain and logs in with `mcp-publisher login http`.